**Q: I have my own script for finding files in our codebase. Could Claude Code use it for the suggestions that show up when I type `@`?**

It can. The `fileSuggestion` setting supplies `@` file autocomplete from your own command. Its scope is `Any file`, so it can live in `~/.claude/settings.json`, `.claude/settings.json`, `.claude/settings.local.json`, or your organization's managed settings.

One interaction to know about: the `disableAllHooks` setting turns off hooks, a custom status line, and a custom `@` file suggestion command at once. If your command doesn't seem to be in use, check whether `disableAllHooks` is on.